Workload authorization grants (WAG), the Claude Managed Agents beta that lets an agent call an MCP server as itself, have four prerequisites on the Claude API. Your organization needs access, which is given by request. The MCP server must support WAG, and the server's own documentation is the place to confirm that. An agent must declare that MCP server. Finally, you need permission to create vaults and credentials in the workspace where your agents run.